Integration code called tool implementations is one of five parts of a computing environment for Claude's computer use tool (`computer_toolset_20260801`). The other four are the virtual display, the desktop environment, the applications and the agent loop. Its job is translation: Claude's tool requests are abstract, for example "move mouse" or "take screenshot", and the tool implementations convert each of them into an actual operation in the virtual environment.